**Q: Which package has `MessageCreateParams` in the Anthropic SDK for Java? Same question for `Model` and `Message`.**

All three classes come from `com.anthropic.models.messages`:

```java
import com.anthropic.models.messages.Message;
import com.anthropic.models.messages.MessageCreateParams;
import com.anthropic.models.messages.Model;
```

Each one has its own role when a Java application sends a message request to the Claude API. `MessageCreateParams` holds the request's parameters. `Model` supplies constants that name a model, such as `Model.CLAUDE_OPUS_5_6`. `Message` is the type that the request returns. The client classes are imported from elsewhere: `AnthropicClient` from `com.anthropic.client` and `AnthropicOkHttpClient` from `com.anthropic.client.okhttp`.